# Questions about look-alike names in the Zoom Video SDK for Windows

These answers draw on the Windows Video SDK API reference in the partner-built Zoom plugin (anthropics/knowledge-work-plugins).

**Are `TooFrequentCall` and Call_Too_Frequently the same value?**
No. Call_Too_Frequently is SDK error code 8, raised when a `Sleep()` is needed between calls. The same quick reference lists 0 Success, 1 Wrong_Usage (a method called in the wrong state), 2 Internal_Error (video not ready, subscribing too early) and 7 Invalid_Parameter (NULL pointer, bad HWND). `TooFrequentCall` is value 6 of a different type, `ZoomVideoSDKSubscribeFailReason`.

**Where does that failure reason appear, and what else can it be?**
It is reported by the `onVideoCanvasSubscribeFail` callback. Every value carries the prefix `ZoomVideoSDKSubscribeFailReason_`. None is 0, HasSubscribe1080POr720P is 1, HasSubscribeTwo720P is 2, HasSubscribeExceededLimit is 3, HasSubscribeTwoShare is 4, HasSubscribeVideo1080POr720PAndOneShare is 5 and TooFrequentCall is 6.

**How does `subscribeWithView` differ from `subscribe` when rendering video?**
They belong to the SDK's two rendering approaches. `IZoomVideoSDKCanvas::subscribeWithView(HWND)` takes a window handle and is the Canvas API, which the reference recommends for standard apps and best quality. `IZoomVideoSDKRawDataPipe::subscribe(delegate)` is the Raw Data Pipe, marked advanced and meant for custom processing, effects and recording.

**Which helper handles which kind of live feature?**
RTMP live streaming belongs to `IZoomVideoSDKLiveStreamHelper`, an incoming live stream to `IZoomVideoSDKIncomingLiveStreamHelper`, and real-time media streams to `IZoomVideoSDKRTMSHelper`. `IZoomVideoSDKLiveTranscriptionHelper` is for live transcription.

**Is there one subsession class among the helpers or two?**
There are two: the subsession helper `IZoomVideoSDKSubSessionHelper` and the subsession manager `IZoomVideoSDKSubSessionManager`. They are listed alongside `IZoomVideoSDKCRCHelper` (the CRC helper) and `IZoomVideoSDKNetworkConnectionHelper` (network connection).